**Practice problems with solutions: HTTP setup in the Anthropic Python SDK**

The `anthropic` package is the Python SDK for the Claude API. Since version 1.0 it has been built on the `httpx2` library, not `httpx`. Its client constructor accepts `base_url`, the server that requests go to, and `http_client`, the object that carries them. Try each problem before reading its solution.

**Problem 1.** A developer needs a proxy and has three candidates for `http_client`: a client from the `httpx` package, a raw `httpx2.Client`, and `DefaultHttpxClient`. Which one is right?

*Solution.* Choose `DefaultHttpxClient`, or `DefaultAsyncHttpxClient` in async code, because these classes keep the SDK's default timeouts and connection limits. A raw `httpx2.Client` comes from the right library but is not the class that preserves those defaults. A client from `httpx` must never be passed; objects from that package are rejected or fail at request time.

**Problem 2.** Write one constructor call that targets `http://my.test.server.example.com:8083` through the proxy `http://my.test.proxy.example.com`.

*Solution.* The two URLs go to two different constructors. `Anthropic` takes the endpoint, and `DefaultHttpxClient` takes the proxy.

```python
from anthropic import Anthropic, DefaultHttpxClient

client = Anthropic(
    base_url="http://my.test.server.example.com:8083",
    http_client=DefaultHttpxClient(proxy="http://my.test.proxy.example.com"),
)
```

**Problem 3.** The team wants the server address out of the code. What changes?

*Solution.* Delete the `base_url` argument and put the address in the `ANTHROPIC_BASE_URL` environment variable, which is the alternative way to point the SDK at a different server. The `http_client` line stays as written, so the proxy still applies.